Anthropic's guide "Using CLAUDE.md files: Customizing Claude Code for your codebase" (November 25, 2025) recommends describing a configured MCP (Model Context Protocol) server in CLAUDE.md, the project context file that Claude Code loads into every conversation, so that Claude understands how to use the server. Its illustration covers a Slack MCP server and states where the server may post, what to use it for, what not to use it for, and its rate limit:

```markdown
### Slack MCP
- Posts to #dev-notifications channel only
- Use for deployment notifications and build failures
- Do not use for individual PR updates (those go through GitHub webhooks)
- Rate limited to 10 messages per hour
```